Quizmasters using a pub trivia writing tool want a small proof card under each generated answer: the document's name and the supporting quote. Reference material mixes text files and PDFs, and the developer fears that long quotes will inflate the bill.

Citations on the Claude API supply the card's contents in one consistent way. Both `char_location` citations (from plain text) and `page_location` citations (from PDFs) include three shared fields:

- `document_index`: the document's position, counted from 0 across all document blocks in the request.
- `document_title`: the name for the card's heading.
- `cited_text`: the exact text being cited.

One card component can therefore render either kind. As for cost, `cited_text` does not count toward output tokens, nor toward input tokens when passed back in later turns. Setting `"citations": {"enabled": true}` does increase input tokens slightly, because of system prompt additions and document chunking.